**Q: I'm a regular member, not an admin. Can I adjust how Claude acts in my team's Slack channel, or must everything go through an Owner?**

You can often do it yourself. Claude Tag's replies in Slack carry a `Configure` link in the footer. Channel members who belong to your Claude organization can use it to change three things for that one channel: the `How Claude participates` choice (ambient or mention-only), the channel's instructions and its plugins.

Two exceptions apply. Grid-shared channels have no `Configure` link. Also, an Owner or a Claude Tag admin (on Enterprise, a member whose custom role has the `Claude Tag Admin` permission) can block member edits to this page.